**Four mistaken beliefs about migrating to Claude Sonnet 5.6**

These assumptions concern Messages API code that is moving to `claude-sonnet-5-6`.

**"Sending `disabled` still turns thinking off."** It produces a 400 `invalid_request_error`. Code carried over from Claude Sonnet 5, Sonnet 4.6, Sonnet 4.5, Sonnet 4, Haiku 5.5 or Haiku 4.5 that sends `thinking={"type": "disabled"}` to Claude Sonnet 5.6 receives this text:

```text
"thinking.type.disabled" is not supported for this model. Use "thinking.type.adaptive" and to minimize thinking, set "output_config.effort" to "low".
```

**"A small thinking budget is a workaround."** Claude Sonnet 5.6 doesn't let a request set a budget either. No request parameter other than `output_config.effort` controls how much it thinks. Setting effort to `"low"` reduces thinking and lets the model skip it on simpler requests, although the model then checks its work less.

**"Only the thinking settings need cleanup."** Sampling parameters and tool choice have rules too. Omit `temperature`, `top_p` and `top_k`. Tool choice must be `auto` or `none`. The values `any` and `tool`, which force tool use, have to give way to an alternative to forced tool use. Breaking either rule can return a 400 error.

**"If speed matters, go straight to Claude Sonnet 5.5."** That model, with thinking off, is the last option of three. Choose it only after both `low` effort and prompting Claude Sonnet 5.6 to think less have proved too slow. Its off switch is spelled differently as well: Claude Sonnet 5.5 uses `thinking={"type": "between_tools"}` instead of `"disabled"`.